When a login to a university-sponsored Claude account fails, the right contact is the university's own dedicated support channel. That channel handles troubleshooting for both SSO (single sign-on) and general login issues. The reason lies in who controls the setup: on a Claude for Education account, the SSO configuration is managed by the account's Primary Owner or Owner.